**For debugging, I print the hosted browser's connection URL in my error messages and turn on the vendor's session replay. Any harm in that with a Claude agent?**

Both deserve a second look. With the Claude SDK browser toolset (beta, Python and TypeScript), a hosted session's connection URL can contain a key, so treat it as a secret. Keep it out of logs, tool results, and error text, and do the same with the provider's API key. Remove the URL from those error messages.

A session recording is an additional copy of everything Claude saw and typed. The provider's retention terms apply to that copy, so read them before relying on replay.